Resending is the remedy when an Admin API workspace request leaves some changes possibly saved and others not, and anything already saved won't be applied a second time. Before retrying, check what the response's message says. With customer-owned storage under Enterprise Frontier Safeguards (beta), it may tell you to clear one field first by setting it to `none`. That field is `safeguards_storage`, spelled `SafeguardsStorage` in the C# and Go SDKs and `safeguardsStorage` in the Java and PHP SDKs.